Writing a repository entry in a format outside the accepted repository entry forms gets a Claude Tag Bundle request rejected. So does an unrecognized field in a plugins request, or a newly added plugin entry that is not a plugin ID. The beta Claude Tag API (Claude Enterprise only) also rejects operations that don't fit the targeted organization, Bundle, workspace, or channel. In each case, read the error message and fix what it identifies; the status is `400` with no error code.